`interest_rate_curve` is the LSEG tool that `/analyze-swap-curve` uses to overlay the government curve on the swap curve. In the fourth step of this LSEG Financial Analytics Plugin command, Claude calls the tool twice in sequence, list and then calculate, for the same currency as the swaps. It then computes the swap spread at each tenor, defined as the swap rate minus the government yield. The plugin is part of anthropics/financial-services.